**Schema-conformant calls and a cache breakpoint for a Ruby tool**

To have tool calls guaranteed to match a tool's schema and to place a prompt-caching breakpoint after the tool, set `strict: true` and `cache_control: {type: :ephemeral}` on its `Anthropic::BaseTool` subclass in the Anthropic Ruby SDK. Declaring them once is enough: `create`, `stream` and the beta tool runner all send them each time the tool appears in `tools:`. The declaration that holds such settings is `tool_options`.

```ruby
tool_options strict: true, cache_control: {type: :ephemeral}
```